**Making an MCP server ready for IT-controlled access**

Sofia runs a project-tracking product that exposes a Model Context Protocol (MCP) server. A large customer's IT team asks to decide from its own admin console which employees can reach that server, and she wonders how much she has to change.

The MCP Enterprise-Managed Authorization extension covers this request, and the server's part is small. Her MCP server needs to use an authorization server that accepts ID-JAGs. An ID-JAG (Identity Assertion JWT Authorization Grant) is the token that the customer's identity provider (IdP) issues and that the MCP client exchanges for an access token.

A second step is optional. Sofia can integrate with IdP admin APIs by publishing her server's resource descriptor, so that enterprise administrators can configure access policies for it in their IdP admin console.